AWS Marketplace is the billing channel for Claude Platform on AWS. Usage is denominated in Claude Consumption Units (CCUs) and metered hourly, and the invoice comes monthly in arrears on your AWS bill. A CCU should not be read as a prepaid credit: you hold no CCU balance and make no CCU commitment.